# How to write a current-time tool function for Claude in Python

These steps produce `get_current_datetime`, a tool function for an application built on the Claude API. A tool function is ordinary Python code that is run when Claude determines it lacks information needed to help a user, in this case the current date and time.

**Step 1: Write the function.** It relies on Python's `datetime` module to read the current time, and it formats the result according to a format string.

```python
from datetime import datetime

def get_current_datetime(date_format="%Y-%m-%d %H:%M:%S"):
    if not date_format:
        raise ValueError("date_format cannot be empty")
    return datetime.now().strftime(date_format)
```

The `date_format` parameter exists so that Claude can ask for the time in different formats. The two lines before the `return` validate that parameter and raise an error if it is empty.

**Step 2: Test it with different formats.** With no argument, the function falls back to `"%Y-%m-%d %H:%M:%S"`, which reads as year-month-day hour:minute:second. A shorter format string gives a shorter result.

```python
# Default format: "2024-01-15 14:30:25"
get_current_datetime()

# Just hour and minute: "14:30"
get_current_datetime("%H:%M")
```

**Step 3: Describe the function to Claude.** Write a JSON schema that tells Claude what the function is. Passing the tests in step 2 only shows that the Python works, and creating the function is just the first part of giving Claude a tool.

**Step 4: Integrate the tool into the chat system.** This is the remaining task after the schema is written.